A team lead at a game studio asks when a Bundle was connected to the playtesting channel in Slack, and the engineer who manages it would like to answer from Terraform. The `anthropic_beta_claude_tag_bundle_target` resource of the Anthropic Terraform provider has two read-only string attributes, which are read rather than set in configuration.

The first, `created_at`, is the time the Bundle was attached, and it answers the lead's question. The second, `id`, identifies the Bundle Target, meaning the attachment of one Bundle to one Slack channel or workspace. It begins with `btgt_` and is opaque, so the engineer should treat it as a whole value and not try to read meaning from its characters.